**Q: Why did ClassDojo pick Claude over other models?**

ClassDojo evaluated multiple AI models and chose Claude on three factors it regarded as critical for educational applications: tone, accuracy and safety. Anthropic's ClassDojo case study attributes each to company leaders. Product Lead Brendan Kereiakes spoke to tone, describing responses that matched how teachers and families communicate, and to safety, tied to ClassDojo's duty to protect children's data. Head of Product Tom Pryor spoke to accuracy, saying ClassDojo could not accept hallucinations or factually wrong output. These are ClassDojo's own judgments from its evaluation of models for classroom use.